**How the `claude agents` command line grew: v2.1.139 to v2.1.157**

Agent view is the Claude Code screen that lists background sessions, which are full conversations that keep running with no terminal attached. The command `claude agents` opens it. It first shipped in Claude Code v2.1.139 as a research preview, and its interface and keyboard shortcuts may still change.

The earliest releases added flags in quick succession. Version 2.1.141 brought `--cwd`, which narrowed the session list to a single project. Version 2.1.142 accepted nine more:

- `--permission-mode` and `--dangerously-skip-permissions`
- `--model` and `--effort`
- `--settings` and `--add-dir`
- `--plugin-dir`
- `--mcp-config` and `--strict-mcp-config`

One release later, v2.1.143 added `--allow-dangerously-skip-permissions` to the accepted flags and introduced the `worktree.bgIsolation` setting. The two permission flags have similar names but arrived separately: the one without `allow` came in v2.1.142, and the one with `allow` came in v2.1.143. The older flag also had a gap. Before v2.1.196, `--dangerously-skip-permissions` passed to `claude agents` was silently dropped; v2.1.196 made it show the bypass disclaimer.

Agent selection came last in this group. With v2.1.157, `claude agents` took an `--agent` flag, and sessions dispatched from agent view started to honor the `agent` setting. A stricter check followed in v2.1.191 for `claude --bg`. When the `--agent` name matched none of the user's subagents, the launch failed and the session exited at once with `--agent '<name>' not found`, where earlier versions had run the default agent.